**Q: I work with existing customers more than new prospects. What does Anthropic's knowledge-work-plugins sales plugin offer for accounts we've already won?**

The plugin has a "Customers" group of three skills.

`customer-health` runs a health check on a customer and prepares you for a QBR (quarterly business review), covering the relationship, engagement, risks and value delivered. `customer-voice` pulls direct, attributed customer quotes on a topic from call transcripts and email. `renewal-radar` shows upcoming renewals along with their timing, risk and uplift potential.

A request about what customers have said on a topic fits `customer-voice`, and a question about which renewals are coming up fits `renewal-radar`.